Dmitri wrote a transcript viewer for his company's coding agent. It prints the guidance that the agent receives from a stronger model, and it assumes every content block holds text. He asks whether that assumption is safe, since his tests pass today.

It is not safe. In Claude Managed Agents (beta header `managed-agents-2026-04-01`), that guidance comes from an advisor, a more capable model in the `multiagent` roster. An Anthropic policy determines whether the advisor model's output reaches developers as text or as `[{"type": "redacted"}]` placeholder blocks, and the policy can change without an API change. Code that consumes advisor events should therefore treat `text` and `redacted` blocks as equally normal. Dmitri should check each block's type, covering both the delivery event and the advisor thread's `agent.message` events, and print a marker for redacted blocks instead of crashing:

```
[redacted advice: content withheld by the advisor model's policy]
```